**Can "agent paused" notices go to one mailbox and the daily high-risk session emails to another? This is risk detection on a self-hosted Claude Managed Agents server.**

The email settings have a single list, `mail.recipients` (`CMA_MAIL__RECIPIENTS`), and each alert is sent to every address on it. Both mailboxes would get both kinds of email, and each recipient can see the other addresses.

```yaml
mail:
  host: smtp.example.com
  from: cma-server@example.com
  recipients:
    - alerts@example.com
    - oncall@example.com
```

The list is required and has no default, so the server doesn't start without it once you set any `mail` value besides the password. Write each entry as a plain address, with no display name in front of it.